**Q: I've reviewed a few agent builds, and my instinct is that writing a quantity limit into the system prompt doesn't count as enforcing it. Does the commerce-builder plugin take the same line?**

It does. The commerce-architecture skill of the commerce-builder Claude Code plugin says a cap or a permission in a commerce agent must not be enforced in prompt text alone. It belongs in the executor or the backend.

In anthropics/commerce-agents, the executor is `ShoppingToolExecutor` or `MerchantToolExecutor`, and every call on every path runs through it. The backend is the `StorefrontBackend` or `MerchantBackend` class that a deployment implements, and it enforces eligibility, pricing, inventory, and quantity rules. Your quantity limit is that kind of rule, so it goes in the backend.